A service that reaches a Claude Platform workspace with an organization-scoped key can lose the ability to act there even though its key wasn't created for that workspace. The Developer API keys that were created for the workspace fare worse, becoming archived in a matter of seconds, though they still show up in the Admin API with an archived mark. Historical data remains for reporting while the workspace itself is deactivated. These are the effects of archiving the workspace, which cannot be reversed.